**Continue requests that carry async tool results**

A continue request, meaning any request after the first on a Claude Messages API message thread, carries async tool results like any other new message. That covers running results (the call is still in progress) and late results (delivered in a later request). Late results have a position rule: they go in the first message of the request, ahead of any text in that message. A late result placed elsewhere in `messages` can trigger a 404 error or the `unexpected tool_use_id` error.